### Finding a policy executable's error output

A startup message from Claude Code that cites only the `timeoutMs` limit means the policy executable ran out of time, and nothing it printed is shown. A non-zero exit is more informative, since Claude Code quotes stderr and falls back to stdout when stderr has nothing. To capture stderr on every run, start Claude Code with `--debug` and look in the debug log. These are the diagnostics Claude Code offers for a `policyHelper`.